**Ratings limited to `api.anthropic.com`**

For one Claude API data arrangement, the feature eligibility tables describe only traffic to `api.anthropic.com`, and only after your setup has taken effect. Under this arrangement Anthropic doesn't hold data described as "not stored", but Sealed Safety Data does get written, to your own storage. The arrangement with these limits is Enterprise Frontier Safeguards zero data retention (EFS ZDR), which is in beta.